**Read-only mode is already on. How do we get Claude off in every Slack channel we haven't approved?**

First turn Claude on in your approved channels, because these steps turn it off in channels that are in use. Then do the following once:

1. An organization owner turns off Claude Tag read-only mode.
2. The owner turns off **Enable Claude Tag in Slack** on the Slack page of Claude Tag settings (https://claude.ai/admin-settings/claude-tag/channels/slack).
3. The owner turns read-only mode on again, which stops people from enabling Claude by hand.
4. You audit every channel and workspace with the Claude Tag API (beta, Claude Enterprise only) and clear `enabled` on each workspace and unapproved channel that stores `true`.

Claude also goes off in group direct messages, and possibly in an approved channel shared across an Enterprise Grid.